# Worked Example: Matching Questions to Claude Code Setup Categories

A developer has the Claude Code Setup plugin, which Anthropic publishes in the anthropics/claude-plugins-official repository, and wants to know which Claude Code automations suit her project. She phrases her requests in plain language, which is how the plugin is used.

**First request.** She types:

```
"what hooks should I use?"
```

This question points at the Hooks category. In this plugin hooks mean automatic actions, and the README's examples are auto-format, auto-lint and blocking sensitive files. Which hooks Claude actually recommends depends on the scan of her code, since recommendations are tailored to the codebase.

**Second request.** She then wants a wider view and types:

```
"recommend automations for this project"
```

The phrase "help me set up Claude Code" is another documented way to ask. Neither request names a category, and the plugin covers several beyond hooks.

**Reading the wider answer.** Suppose that she cares about two things: specialist review of her code, and fast ways to run common tasks. For the first she looks under Subagents, the category for specialized reviewers, where security, performance and accessibility are the named specialties. For the second she looks under Slash Commands, the category for quick workflows, whose examples are:

```
/test
/pr-review
/explain
```

These names illustrate the category, and her own recommendations come from what Claude finds in her codebase.